The Masjidbox plugin for Claude, which finds mosques and reads information such as their prayer times, is made up of two components. Its marketplace listing names them under "What's included" as Masjidbox and Masjidbox Docs. They share one address, since each of them connects to mcp.masjidbox.com.